**Why is Claude Code still calling `api.anthropic.com`?**

*AWS credentials are loaded and the workspace ID is exported, but traffic isn't going to Claude Platform on AWS. What did I miss?*

Probably the switch that selects the provider. Claude Platform on AWS is opt-in, even with AWS credentials in your environment. `CLAUDE_CODE_USE_ANTHROPIC_AWS` is likely unset, or it holds a value that doesn't parse as truthy. Set it to `1`:

```bash
export CLAUDE_CODE_USE_ANTHROPIC_AWS=1
```

Start Claude Code and run `/status` to see which provider it resolved. Watch for two competing variables as well: `CLAUDE_CODE_USE_BEDROCK` (Amazon Bedrock) and `CLAUDE_CODE_USE_FOUNDRY` (Microsoft Foundry). Either one takes precedence over Claude Platform on AWS when set, so unset them.